Giving clients the right model for each release is the reason NRI tests models on an ongoing basis, as the company's Code w/ Claude 2026 session description explains. NRI does not stop at standard LLM benchmarks. It runs evaluations framed from a business perspective, and these span industries and types of business.